Claude Security's migration from the earlier version to the latest version copied some project data and left other data behind. Findings came across together with their status. Scan history was not copied, and schedules were not copied either. Anthropic set out these terms in the Claude changelog on November 23, 2026, when it announced that the earlier version was retired and that most Claude Enterprise projects had moved automatically.